**What happens to data from the window when my customer-owned storage bucket was failing? Who works out whether anything has to be recovered?**

Your Anthropic account team does, once you tell them the bucket works again. After a failure, get the bucket through the Claude Admin API with `GET /v1/organizations/external_storage/{external_storage_id}`, using an Admin API key or `org:admin` token and the beta header `anthropic-beta: efs-2026-10-01`. If `status.healthy`, the result of the latest check that reached one, is `true` again, send the account team that news. They can then confirm whether Anthropic needs to recover data from the time the bucket failed. Add this message to your recovery steps alongside the report you sent when the failure began.